**Q:** New laptop, first day with the Anthropic Go SDK. I've already run `ant auth login` in my terminal. Do I also have to paste a key into my Go file to try Claude Managed Agents locally?

**A:** No. Construct the client without arguments and it finds credentials in your environment:

```go
client := anthropic.NewClient()
```

Three sources work with this default form: the `ANTHROPIC_API_KEY` environment variable, the `ANTHROPIC_AUTH_TOKEN` environment variable, or a profile created by `ant auth login`, the login command of the Anthropic CLI. Since you have logged in with `ant`, your profile is a source the client can resolve. For local development, this zero-argument call is the preferred approach, and a key should not be hardcoded in your source file.